Before editing an iPhone or iPad widget that holds a long streak, check whether the edit alters what the widget relies on. Entries are wiped if the new version drops location, Claude, a connected app, or content from a chat or scheduled task. They are also wiped if it gains a site or more access. The rule concerns changes a person asks Claude to make to a Claude-made Home Screen widget, a beta for Pro, Max, and Ultra.